**We turned on `auto` for our tools. What else should be in place alongside it, and why isn't it enough alone?**

Under the `auto` permission policy in Claude Managed Agents (beta), the server evaluates each tool call and allows, denies or pauses it. That evaluation can draw on earlier tool results, so wording inside a result, such as a page the agent fetched, can sway the decision about a later call. Back it with four other controls. Use limited networking on the environment, so the sandbox reaches only the hosts the agent needs. Give any key the agent uses narrow permissions. Set a budget, and add an alert on idle sessions. Where text in a tool result should never be enough to trigger a tool, give that tool `always_ask` instead.